A travel-booking bot rewrites its system prompt on every request to insert the current time. On Claude Opus 5.5, a later turn fails with `The block is bound to a different conversation`.

That message points to preserved thinking, the Claude API feature that determines whether a model can use a thinking block sent back from an earlier turn. On models with it, a block is tied to what came before it: `system`, `tools` and every earlier message. If any of these changes, the block fails the prefix check, and the request can get a 400 error.

The fresh timestamp changes `system`, so the earlier blocks no longer pass. The developer should only add to the conversation, leaving the system prompt, the tool definitions and past messages as they were first sent. Trimming an old message or editing a tool description between requests would cause the same failure.